Under Claude Tag read-only mode, a manual change that the mode permits in claude.ai or Slack can overwrite a value set earlier through the Claude Tag API (beta, Claude Enterprise organizations only). The later change wins. Turning the mode off widens this further, since people can then replace any setting and any attachment of a Bundle, the Claude Tag object that gives Claude access to things such as repositories and credentials.